# Decision guide: delete, cancel or archive in the Anthropic TypeScript SDK

Resources in the Anthropic TypeScript SDK do not all have a `delete` method, so a cleanup script has to choose its call per resource. Below, `client` is the SDK client and `{ ...params }` is a request parameters object.

**A message batch.** Two choices exist. `client.messages.batches.cancel(messageBatchID, { ...params })` sends POST /v1/messages/batches/{message_batch_id}/cancel and returns a `MessageBatch`. `client.messages.batches.delete(messageBatchID, { ...params })` sends DELETE /v1/messages/batches/{message_batch_id} and returns a `DeletedMessageBatch`.

**An uploaded file.** A file created with `client.files.upload({ ...params })` (POST /v1/files, returning `FileMetadata`) is removed with `client.files.delete(fileID, { ...params })`. That call is DELETE /v1/files/{file_id}, and its result is a `DeletedFile`. To see the files first, `client.files.list({ ...params })` sends GET /v1/files and returns a `FileMetadataPageCursor`.

**An external key of the organization.** `client.organization.externalKeys.delete(externalKeyID)` takes only the ID, uses DELETE and returns an `ExternalKeyDeleteResponse`. The same namespace has `create`, `retrieve`, `update`, `list` and `validate`.

**A federation issuer.** For `FederationIssuer` objects the SDK's API reference lists `archive` where other resources have `delete`. Call `client.organization.federation.issuers.archive(federationIssuerID)`, which sends POST /v1/organizations/federation_issuers/{federation_issuer_id}/archive and returns the `FederationIssuer`.

**An API key of the organization.** The API reference lists neither a delete nor a create method on `client.organization.apiKeys`. The available calls are `retrieve(apiKeyID)` and `update(apiKeyID, { ...params })`, which use GET and POST on /v1/organizations/api_keys/{api_key_id} and return an `APIKey`, plus `list({ ...params })`, which returns an `APIKeysPage`.

| Resource | Listed options |
|---|---|
| Message batch | `cancel` (POST), `delete` (DELETE) |
| File | `delete` (DELETE) |
| External key | `delete` (DELETE) |
| Federation issuer | `archive` (POST) |
| API key | no delete method listed |